**Briefing: the Chronograph connector for Claude**

*What it is.* Chronograph has a listing in the Claude marketplace, where it is presented with the line "Interact with your Chronograph data directly in Claude." The listing uses two terms for the offering: it calls it a connector, and it also calls it the Chronograph MCP server. An "Add to Claude" link appears on the page.

*Who it is for.* According to the listing, the connector is designed for private investment workflows. What it supplies to those workflows is programmatic access to portfolio analytics and reporting data.

*What users can do with it.* Five activities are named in the description of the MCP server:

1. Querying portfolio data
2. Analyzing investments
3. Searching for entities
4. Retrieving performance metrics
5. Accessing Chronograph's help documentation

Four of the five concern portfolio, investment, entity or performance information. The fifth is different in kind, since it reaches Chronograph's own help material.

*Which tools it provides.* The listing enumerates seven tools, the individually named functions that the server offers, in this order:

- `query-help-center-documentation`
- `get-help-center-article`
- `top-exposures`
- `run-query`
- `entity-search`
- `commitment-history`
- `investment-metrics`

Two of these names refer to the help center. The remaining five names refer to exposures, queries, entities, commitments and investment metrics. The marketplace page gives the tools by name only, so their inputs and outputs are not described there.